**Q: Our ERP is Infor M3. I'm guessing Claude for Manufacturing can't get everything it wants from it. True?**

True. Infor M3 gives the Claude for Manufacturing plugin no standard cost, no quote history and no routings. The skills say so when this applies and use their fallbacks, which are covered in the plugin's file `shared/erp-connectors.md`.

M3 remains one of the plugin's two ERP options, alongside Oracle NetSuite, and a plant connects one of them. To use M3, add your company's Infor M3 MCP server as a custom connector in Claude's connector settings, with the server address from your Infor administrator. The plugin only reads from M3.